**Briefing: Anthropic's redesigned Claude projects**

**What was announced.** On September 17, 2026, Anthropic published "Projects redesigned: from folder to conversation," which introduced a new experience for Claude projects, available in beta in Claude Code.

**The problem Anthropic named.** By the company's account, managing multiple sessions across a build used to leave the organizing to the user, who had to divide the work, juggle handoffs and stitch the results back together.

**What changes.** In a redesigned Claude Code project, the user describes what needs to get done and Claude manages the work. It scopes the request, delegates the work, coordinates parallel threads (the parts of a project that do the work), reviews the outputs and assembles the finished result. The user can steer progress throughout, even from a phone, and work continues after the user steps away from the computer.

**What it is built for.** Anthropic designed projects for long-running or agentic workflows, which it describes as work that takes longer than one reply and has more than one part. Every thread adds to a shared memory and draws from it. Anthropic says this reduces the need for complex prompt engineering.

**Who had access at launch.** The beta opened on the day of the announcement to select Claude Pro and Max subscribers. Two conditions applied: they had to use cloud sessions in Claude Code, and they could not have any existing projects on the web or desktop. Pro or Max subscribers who did not yet have access could join a waitlist.